**`maxEffort` in Claude Desktop on third-party (3P)**

`maxEffort` is a field on an entry of `inferenceModels`, the list of models that the picker offers. It sets the highest effort level (how much thinking Claude puts into a response) that Claude Desktop offers for that model in the Claude and Code tabs. The accepted values are `low`, `medium`, `high`, `xhigh` and `max`, and the picker labels `xhigh` as **Extra**. Levels above the cap don't appear in the **Effort** control. A value that Claude Desktop doesn't recognize caps the model at low.

```json
{
  "inferenceModels": [
    { "name": "claude-sonnet-5", "maxEffort": "high" }
  ]
}
```